**`updated_fields` on a Claude Security asset-updated activity**

`updated_fields` is an optional array of strings on the `claude_security_scan_project_asset_updated` activity, which the Claude Compliance API returns from `GET /v1/compliance/activities` when a repository's scan settings change in a Claude Security scan project. The array names the settings whose value changed. Example entries are "branch", "base_paths" (the directories that are scanned) and "exclude_paths" (the directories left out). The list can be empty, so an activity does not always name a setting.